Notion is a collaborative AI workspace where teams and agents work together. Millions of people use it, from individuals to Fortune 100 companies. Anthropic's Claude Managed Agents case study lists Notion as a large software company based in North America, and says Claude powers AI features across the Notion product that help users write, search and automate data entry.